For a week-by-week view of what each employee has worked on, Windmill provides summaries that are generated by AI and surfaced automatically from the work tools connected to it. Windmill calls these weekly summaries AI recaps. A user can retrieve them from inside Claude by way of the Windmill HR connector, which appears in the Claude marketplace.